A research director is reviewing a draft report on a newly covered stock. The part that gives the firm's call states a target price and then stops, and he wonders what else a reader should find there.

Anthropic's initiating-coverage skill, in the equity-research plugin of its financial-services repository, spells this out in Task 5 (Report Assembly). The Price Target & Recommendation part is 300-500 words long and covers four items:

- the final recommendation
- the price target, with upside %
- key catalysts, with timeframes
- key risks to the target

Against that list, his draft lacks the upside percentage, the dated catalysts and the risks. The repository's README states that its agents draft analyst work product for review by a qualified professional and do not make investment recommendations, so the text remains a draft staged for human sign-off.